**Questions and answers: reading Compliance Settings in the Claude API**

*How does an organization retrieve its Compliance Settings?*
It sends a GET request to `/v1/organizations/compliance_settings`. The Claude API calls this operation Get Compliance Settings.

*Which type represents the state of the settings?*
The type is `ComplianceSettingsState`, and it has exactly two alternatives: `ComplianceSettingsStateEnabled` or `ComplianceSettingsStateDisabled`. Each alternative is an object with a `type` field.

*What distinguishes the two alternatives?*
The value of `type` does. `ComplianceSettingsStateEnabled` has `type: "enabled"`, with the default `enabled`. `ComplianceSettingsStateDisabled` has `type: "disabled"`, with the default `disabled`. Written as JSON, one object per line, the two are:

```json
{"type": "enabled"}
{"type": "disabled"}
```

*Can the Compliance API always be disabled?*
No. When the organization has a feature that requires the Compliance API, it can't be disabled. The error for that condition has the code `compliance_api_in_use` and HTTP status 400.

*How does someone find out which feature is responsible?*
The error message of `compliance_api_in_use` states which feature requires the Compliance API.

*Where does an organization turn for help with that error?*
According to Anthropic's documentation, it should contact Anthropic support.